`axt-verify` holds each checkpoint of the Access Transparency transparency log (beta) to three requirements. A checkpoint is the signed statement committing to all log entries so far. Its origin must be the one derived for your organization. It must have a valid signature from every key built into the release you run, not merely one of them. And it must be a well-formed signed note, so a root hash that is not 32 bytes long disqualifies it. Missing any requirement ends the check with exit status `1`, a verification failure.